To get a step-by-step operational procedure written up with Anthropic's Operations plugin, a user types a slash command and then the name of the process or task. The argument hint "<process or task name>" indicates what belongs after the command. That command is `/runbook`, and it calls the plugin's runbook skill, whose usage line reads:

```
/runbook $ARGUMENTS
```

Here `$ARGUMENTS` stands for the process or task name that the user supplies.